# A pairing session: the agent forgot its instruction after compaction

Two engineers are debugging a writing agent that runs `claude-mythos-5-2`, a model with preserved thinking, on the Claude API with compaction (beta, header `compact-2026-09-04`).

**Ravi:** Midway through, I sent a `role: "system"` entry in `messages` asking for British spelling and setting a per-message effort level. Since compaction, neither applies.

**Lena:** That entry was among the summarized turns. Text instructions and effort levels in summarized system messages stop applying. Their tool changes are what can carry over.

**Ravi:** Then I'll move the spelling rule into `system`.

**Lena:** The API would still accept the block, just as it would with other `tools` or another model that supports on-demand compaction. But you have kept turns, meaning turns after the block, and that change can invalidate their thinking.

**Ravi:** Is there a safe way to edit `system`?

**Lena:** Compact the whole conversation so that no turns are kept, and make the edit on the following request. You don't need that here, though. Appending to `messages` adds an instruction or changes the available tools without touching `system` or `tools`.

**Ravi:** I'll insert the system message right under the block, where it's prominent.

**Lena:** Not there. Before or between the kept turns, it invalidates every kept thinking block that follows it. Send the block, then the kept turns, then your new `user` message, and put the system message directly after that.

**Ravi:** Do I move it down to the end on each later request?

**Lena:** No. Leave those entries where they are and append new turns below the system message.